Each night, a wholesale florist's software has Claude work through supplier price sheets on its own and assemble an order plan. To make that happen, the lone developer wrote a loop that feeds results back to the model, an isolated box for running its work, and a progress feed for the dashboard. Maintaining that scaffolding now eats his week.

Claude Managed Agents, launched in beta on April 8, 2026, addressed this kind of job. It arrived as a fully managed agent harness for running Claude as an autonomous agent, and it supplied secure sandboxing, built-in tools and server-sent event streaming, which line up with the three pieces he built by hand. Developers created agents, configured containers and ran sessions through the API. Every endpoint required the `managed-agents-2026-04-01` beta header, so his agent, container and session calls all had to include it.